A Claude Code project, one ongoing conversation where Claude starts a thread per task, is worth creating when the work has a goal that outlasts one session and keeps producing tasks. One goal across many repositories fits well: for "Bring every service up to the new lint config," Claude can run a thread per repository, each with its own pull request. Projects is in public beta on Pro, Max, Ultra, Team, and Enterprise plans.